**The `observation_template` document for math**

`id: "observation_template"` identifies the observation template in the math guidance of Anthropic's `k12-lesson-plan-creation` skill. It has four sections: "How to use this", "Look-fors", "Anticipated challenges" and "Exit-ticket sort". The "Look-fors" section includes a `fill_table` headed Student, Strategy seen and Next step, with 8 blank rows.

```
sections:
  "How to use this"        one-paragraph instructions
  "Look-fors"              from_shared:look_fors
                           fill_table headers=[Student, Strategy seen, Next step] blank_rows=8
  "Anticipated challenges" from_shared:misconceptions
  "Exit-ticket sort"       from_shared:exit_ticket
```